# Lecture notes: nested resources borrow the parent's permission

Many routes on Claude Models on Google Cloud (Anthropic managed) address something inside another resource: a thread or resource in a session, a credential in a vault, the versions of an agent. Google Cloud IAM checks one permission per route. For these nested objects, the permission is named after the parent.

**Writes count as updates to the parent.** Three routes modify a session's resources, and all of them need `sessions.update`:

```
POST   /v1/sessions/{session_id}/resources
POST   /v1/sessions/{session_id}/resources/{resource_id}
DELETE /v1/sessions/{session_id}/resources/{resource_id}
```

The `create` and `delete` verbs apply to the session itself. `sessions.create` authorizes `POST /v1/sessions` and nothing else, while `sessions.delete` authorizes only `DELETE /v1/sessions/{session_id}`.

Vault credentials follow the same shape. Creating one with `POST /v1/vaults/{vault_id}/credentials`, changing one with `POST /v1/vaults/{vault_id}/credentials/{credential_id}` and deleting one with `DELETE` on that same path are all governed by `vaults.update`. `vaults.create` is limited to `POST /v1/vaults`, and `vaults.delete` is limited to `DELETE /v1/vaults/{vault_id}`.

**Reads use the parent's `get`.** No thread permission exists. `sessions.get` lists and reads threads, and it also covers `GET /v1/sessions/{session_id}/threads/{thread_id}/events` and `GET /v1/sessions/{session_id}/threads/{thread_id}/stream`. In the same way, `GET /v1/agents/{agent_id}/versions` needs `agents.get`, which the Admin, User and Viewer roles all hold. Creating an agent (`POST /v1/agents`, `agents.create`) and updating one (`POST /v1/agents/{agent_id}`, `agents.update`) are reserved for Admin and User.

**Archiving a thread keeps its own verb.** `POST /v1/sessions/{session_id}/threads/{thread_id}/archive` needs `sessions.archive` rather than `sessions.update`. Only `roles/claude.admin` and `roles/claude.user` hold it.